# Questions about Claude Tag's connection and pairing errors

**Are "This workspace is connected to a different Claude organization" and "Already connected to a different organization" the same error?**

No. In Claude Tag, the first reaches a person who is connecting their own Claude account from Slack. The second appears in the console during setup, when it rejects a pairing code, the code that links a Slack workspace to a Claude organization.

**What does the first message say about my account?**

The Claude account you signed in with after selecting **Connect Claude account** belongs to a different Claude organization than the one paired with this Slack workspace. You see the refusal on the browser page, and Claude also sends the message as a DM.

**Did the failed attempt leave my account partly linked?**

It didn't. Claude refused the connection and left nothing connected.

**My work account is in the right organization. Why was I refused?**

Check which account your browser was using. The connect flow takes whichever Claude account the browser is already signed in to, so a different account may have been offered in place of the one you meant. Sign out at claude.ai before you try again.

**The console says my claim code is invalid, expired, or already used. Is that an organization mismatch too?**

This is a third error, and it concerns the pairing code itself. Codes are single-use and expire 15 minutes after Claude posts them. The console shows the message when a code was already redeemed, timed out, or came from a different workspace.